The save keeps getting refused. An administrator at a publishing house has picked the safeguards card and both storage settings for the workspace behind an internal manuscript-tagging tool, yet the change won't go through.

One thing to check is the Compliance API. Turning on Enterprise Frontier Safeguards (EFS), in beta on Claude Platform on AWS, also turns on Access Transparency for that workspace unless it's already on. Access Transparency records access by Anthropic personnel to the data it covers. It can't turn on while the Compliance API is off, and in that case Anthropic refuses the save.

The administrator opens the Compliance page of the Claude Console in another tab and checks the **Compliance API** toggle, then saves on the Data retention page once it's on. Before saving, she should know that Access Transparency can't be turned off afterward. On this platform it turns on for one workspace at a time.